**Get Bundle Target: error codes**

Get Bundle Target, a beta Claude Tag endpoint of the Claude API that retrieves one Bundle Target, has four specific error codes, and each one uses HTTP status 403:

- `api_key_scope_missing`
- `claude_tag_writes_not_enabled`
- `compliance_configuration_restricted`
- `organization_level_scoped_api_key_required`

The list is not exhaustive, because any method can also return the general HTTP errors.